Perhaps your repository holds a file naming the plugins Claude ought to load in Slack, or a deployment pipeline should deliver a plugin to one team, or a plugin needs to quit loading altogether. Each of these is a reason to manage the plugins of a Claude Tag Bundle, which supplies Claude's tools in Slack, over the API. That API is the Claude Tag API, currently in beta and open to Claude Enterprise organizations alone.